**Have attachments uploaded from the Claude Office add-in always had the 28-day expiry?**

No. The Claude for M365 add-in started setting an expiry on September 15, 2026. Earlier versions set no expiry on the files they uploaded. This concerns files that users attach while signed in with a Claude account, which the add-in uploads to Anthropic when they are attached. Since that date, each such file expires 28 days after upload, unless Anthropic does not accept an expiry for the user's organization, in which case the file goes up without one. When you count retention for older uploads, don't assume the 28 days applied, and keep in mind that the add-in does not delete files itself.